Get Project Usage is the call for finding the name of a project whose ID starts with `chan_` in a report from the Usage and Cost Analytics API on Claude Platform (beta, header `analytics-usage-cost-2026-08-24`). The name is in `project_name` (`projectName` in Java and PHP, `ProjectName` in C# and Go). That field is `null` for a private project, a deleted project, or a project with no name, so matching those IDs to names might not be possible. Get Chat Project Usage is the wrong call for these IDs.